An A/B test that picks between `claude-opus-5-6` and `claude-opus-5-5` on every request, rather than once per conversation, works against prompt caching on the Claude API. Caches are kept per model, so a turn that lands on the other model differs from the turn before it. The same happens when a router or a fallback swaps models. Keeping `model` fixed for the whole cached conversation avoids the miss. Cache diagnostics labels this situation with the `cache_miss_reason` type `model_changed`.